**Ten days in June 2026: a short chronology for Claude API developers**

Four announcements between June 2 and June 11, 2026 touched billing, model lifecycle, Apple development, and tools.

**June 2, billing.** The Claude API stopped charging for one kind of refused request. If a response came back with `stop_reason: "refusal"` and Claude had generated no output, the request was no longer billed. The condition was part of the rule: it covered refusals that produced nothing.

**June 5, a countdown.** Anthropic announced that Claude Opus 4.1, model ID `claude-opus-4-1-20250805`, was deprecated. Its retirement on the Claude API was scheduled for August 5, 2026, two months after the announcement, and Claude Opus 4.8 was the recommended replacement.

**June 9, Swift.** A Swift package, released in beta, added Claude to Apple's Foundation Models framework as a server-side `LanguageModel`. An app could reach Claude through `LanguageModelSession`, the same API it used for Apple's on-device model, on iOS 27, macOS 27, visionOS 27, and watchOS 27 (beta). The programming interface was shared, but Claude ran on a server and not on the device.

**June 11, tool versions.** Three tools each gained a new version string, and none of the three required a beta header:

- code execution tool: `code_execution_20260521`
- web search tool: `web_search_20260318`
- web fetch tool: `web_fetch_20260318`

The digits in those strings differ from the day support was announced, so copy them exactly. The two web tools share the suffix `20260318`, while code execution uses `20260521`.

Of these four entries, only the June 5 deprecation set a deadline.